An optometry chain's ordering tool has Claude read a patient's prescription and call a lens-ordering function. The developer needs validated arguments and must decide where the patient's details go in the request.

With strict tool use on the Claude API (`strict: true`, HIPAA eligible), protected health information (PHI) should appear only in message content, meaning prompts and responses, where HIPAA safeguards protect it. It never goes in the tool schema, because compiled schemas are cached separately without the same protections. In this Python SDK call, `prescription_text` holds the patient's details and the schema stays generic:

```python
client = anthropic.Anthropic()
response = client.messages.create(
    model="claude-opus-5-6",
    max_tokens=1024,
    messages=[{"role": "user", "content": prescription_text}],
    tools=[
        {
            "name": "order_lenses",
            "strict": True,
            "input_schema": {
                "type": "object",
                "properties": {
                    "patient_name": {"type": "string"},
                    "prescription": {"type": "string"},
                },
                "required": ["patient_name", "prescription"],
                "additionalProperties": False,
            },
        }
    ],
)
```